`ANTHROPIC_PROFILE` must name a profile that exists when a current Anthropic SDK reads it. A profile is a saved Claude API login created by `ant auth login` in the Anthropic CLI. If the name matches nothing, current SDKs treat that as an error and do not fall through to other credentials. Two older release lines differ: the TypeScript SDK before 1.0 and the PHP SDK before 1.0 skip the missing profile.